Some Claude for M365 users are asked to log in again when they move to a different Office app. Ordinarily, where Office offers the add-in storage, the add-in saves a duplicate of the sign-in there and restores from it if the copy in the browser is gone. One type of sign-in gets no duplicate and lives in local storage alone, which can lead to the extra prompt. It is a Claude account sign-in to an organization that manages the add-in from the Enterprise Admin Console.